**`auto_raise` on a spend limit**

`auto_raise` is a read-only field of the Claude API's `spend_limit` object. It describes the automatic raise on the limit, or is `null` if there is none. Only a Claude Enterprise member's per-user limit can have one. The raise is set when that member's spend limit increase request is approved automatically. Anthropic reverts the limit some time after the raise's `expires_at`.